Two mistakes are easy to make when saving the outputs of a Claude Managed Agents (beta) session: trying to download the inputs you mounted, which appear in the same list, and using an untrusted filename as a path. The Python loop below avoids the first by testing `f.downloadable` and the second by naming files after `f.id`. The transfer itself is `client.beta.files.download(f.id)` followed by `.write_to_file(out_path)`.

```python
import os

out_dir = os.path.join("session_files", session.id)
os.makedirs(out_dir, exist_ok=True)

files = client.beta.files.list(
    scope_id=session.id,
    betas=["managed-agents-2026-04-01"],
)
for f in files.data:
    if not f.downloadable:
        continue
    out_path = os.path.join(out_dir, f.id)
    client.beta.files.download(f.id).write_to_file(out_path)
```